**A missing permission field in `agent.custom_tool_use` events**

A client for the Claude Managed Agents beta on Amazon Bedrock may look for permission information on `agent.custom_tool_use` events and find it absent. That is the result when no custom tool on the agent has a `permission_policy` (`permissionPolicy` in PHP and Java, `PermissionPolicy` in Go and C#). To avoid it, give a policy to one or more custom tools. The field in question is `evaluated_permission`, spelled `evaluatedPermission` or `EvaluatedPermission` in those same language pairs.